**Decision guide: which Code Review Agent fits a codebase?**

The claude-automation-recommender skill, part of the claude-code-setup plugin for Claude Code, offers three subagent templates under the heading Code Review Agents. A subagent is a specialized Claude instance that runs in parallel with its own context window and tools. The questions below follow the signals in the skill's `subagent-templates.md`.

**Is the codebase large or busy?** More than 500 files, frequent code changes, or a team that wants consistent review all point to code-reviewer. It performs automated code quality checks in parallel while the developer continues working, with Read, Grep, Glob and Bash.

**Does the code touch logins, money, user data or keys?** Choose security-reviewer when the project shows `auth/`, `login` or `session` patterns; `stripe`, `payment` or `billing` patterns; `user`, `profile` or `pii` patterns; or environment variable patterns that suggest API keys in code. Its targets are OWASP vulnerabilities, auth issues and data exposure. It gets only Read, Grep and Glob, read-only for safety.

**Are tests thin, or is test tooling already in place?** Few test files compared with source files, a `tests/` or `__tests__/` directory, or jest, pytest or vitest among the dependencies suggest test-writer. It generates tests that match project conventions, using Read, Write, Grep and Glob.

**Which model?** All three templates specify sonnet, which the skill's model selection guide calls balanced and names as the recommended default for most review and analysis tasks. The same guide reserves haiku for simple, repetitive checks, describing it as fast and cheap but less thorough, and opus for complex migrations and architecture, describing it as thorough but slower and more expensive.